The meeting number, password and JWT for the Zoom Meeting SDK for Linux demo are supplied in a text file, under the keys `meeting_number`, `meeting_password` and `token`, alongside a `recording_token` key. In the same file, four "true"/"false" flags cover raw media. The sample in the Zoom plugin for Claude turns the two Get flags on and the two Send flags off:

```
GetVideoRawData: "true"
GetAudioRawData: "true"
SendVideoRawData: "false"
SendAudioRawData: "false"
```

The plugin's Linux guide names this file `config.txt`.